**Our marketplace is on a shared drive. Do I need to bump the version and ask everyone to update each time I tweak a plugin?**

No, not for plugins with relative-path sources. When users add your Claude Code marketplace from a shared directory, Claude Code reads those plugins directly from that directory instead of copying them. You can edit the files in place, with no update step and no version bump.

Users see your edits the next time they start a session. Someone who wants the change in a session that is already open can run:

```
/reload-plugins
```

This applies to entries whose `source` is a relative path, such as `./plugins/formatter`, in a marketplace added from a shared directory.